What does an Owner need in order to add an MCP tunnel connector in Claude Enterprise with **Tunnel OAuth configuration** (the setting that stores the OAuth URLs) turned on? The handover has four parts: the collected values for that setting, the authentication settings to pick, any OAuth client ID, and the address of the MCP server. That address is built by appending the server's path to its tunnel hostname, and it is called the connector URL.